**Pointing Claude at a page in a PDF**

To direct a question at one page of a PDF, open the file in a PDF viewer and use the number shown there. That number is the logical page number, the recommended way to cite pages in Claude API prompts. Arrange the message so that the PDF arrives first and your wording follows, which means the `document` block precedes the `text` block in `content`.